**Q: I set an Anthropic service account's role to admin in Terraform. If I delete that line, it drops back to the default role, doesn't it?**

It doesn't. On the `anthropic_service_account` resource in the Anthropic Terraform provider, removing `organization_role` from the configuration keeps the current value, so a service account set to "admin" stays "admin".

`organization_role` is an optional String that sets the org-level role. It accepts two values, "admin" and "developer", and it defaults to `developer`. Since deleting the line changes nothing, state the role you want explicitly:

```terraform
resource "anthropic_service_account" "example_service_account" {
  name              = "ci-deploy-bot"
  organization_role = "developer"
}
```

The name `ci-deploy-bot` here is a sample.